A team looking for a third way to authenticate a machine-to-machine client in the Model Context Protocol (MCP) OAuth client credentials flow would not find one in the design accepted from the 2025-07-23 proposal. That design, SEP-1046, stopped at RFC 7523 JWT Assertions and client secrets over HTTP Basic authentication, to keep interoperability high and SDK complexity low. Other methods, mTLS among them, were excluded. SEP-1046 does not show later protocol changes, which belong to the current MCP specification and its changelog.